Getting a legal tool into Anthropic's suite of legal plugins takes three steps on the provider's side. Step one is to publish an MCP (Model Context Protocol) server with documentation of its tools, auth flow and data coverage. Step two is a pull request adding the server's URL, auth method and a one-line description of what it gives Claude to the `.mcp.json` of the relevant plugin. Step three is a note naming the practice areas or plugins that benefit most. The "How to submit" part of CONNECTORS.md in Claude for Legal lays out this process.